Adding tool search makes sense on Claude Platform once an agent has 10 or more tools, or once its baseline context usage becomes noticeable. Either condition is enough. Tool search keeps tool definitions out of the context window until Claude asks for them, so it fits best when most of the agent's tools aren't needed on every turn and would otherwise be loaded upfront without being used.